A `compaction` block, the signed summary from Claude API on-demand compaction, is accepted on any model that supports the `compact-2026-09-04` beta. It is also accepted alongside any later `system` or `tools` values, including ones that differ from what the compaction request used. Changing either field has a single possible consequence: it can invalidate the thinking in the turns kept after the block. Nothing else is affected.